**Wait tool side effect: a paragraph in the system prompt**

The wait tool, declared as `{"type": "wait_20261101", "name": "wait"}` so that Claude can wait for async tool results, might lead the Claude API to add a short paragraph to the system prompt. That paragraph takes up some of the context window but isn't counted toward input tokens. Application code has nothing to do with it: the developer doesn't write or parse the paragraph, nor the text that the API adds to running results and late results.